A research technician on a Team plan began listing by hand everything in her old workspace so she could tell what the move from the standalone Claude Science app had dropped. Claude already reports this. When she finishes adding her work, the last screen shows any skipped skills, Specialists or large files, and offers a full report to download.

That report matters on Team and Enterprise, where websites she allowed in the app don't come over automatically. She can copy her list, or find it in the full report, and ask her admin to add the sites. A colleague on Pro, Max or Ultra sees something extra on that screen: an **Add** button for some custom connectors, so they don't need typing in again.